**How to write a latency requirement for a Claude API feature**

A line such as "responses must be fast" cannot be tested. These steps turn it into a requirement that can.

1. **Name who is waiting and for what.** Latency is assessed per completed task, on the wait the application's users actually feel, so the requirement starts from that wait.

2. **Pick from the four measures.** Time to first token is the delay before the response starts. Time to first visible output is the delay before usable output arrives. Time to finish is the delay until the response is complete. Output speed is tokens per second between the first token and the last. Together they identify where a wait comes from.

3. **Spell out abbreviations.** "TTFT" can mean the first token of any kind, thinking included, or the first output after thinking, which is how many people use it. If an existing dashboard already reports TTFT, read its timing code or logs to learn which one it records. "TTLT" is what some call time to finish.

4. **Set the boundary correctly for agents.** Time to finish describes a single response. An agent's requirement has to span the entire task, meaning all calls in the loop plus whatever happens between them.

5. **Keep non-model time inside the boundary.** Users also wait through tool execution, network time, queues, a compaction, a retry after a rate limit and the application's own processing. A requirement that leaves these out hides one of the five ways to shorten a task, which is reducing time outside the model.

A finished requirement might read: "For the research agent, we track whole-task time, from the user's request to the completed result, including tool execution and retries."